An accessibility checker built on the Claude API reads web pages and lists problems such as missing image descriptions. Many test pages are clean, so "no problems found" is often correct. The scoring code treats an empty list and an empty response as the same thing.

That shortcut breaks the eval. A negative answer is something the model asserted after examining the page. "No answer" is different: the output was empty, crashed, truncated or unparseable. When the grader (the scoring code) gives both the same label, a runner that errors on every page scores identically to one that carefully found nothing.

The grader therefore needs two labels, one for an asserted negative and one for a failure to produce an answer. The same check applies to any detection, classification or retrieval eval in which "none" is a valid result.